# Troubleshooting: my Claude API agent got cheaper but slower

**Symptom.** After a round of cost reduction on the Claude API, dollars per task fell, but results now take longer to arrive.

**Likely cause.** Several cost levers pay for their savings with added latency. Check for the three most obvious ones first:

- **The Batch API**, an asynchronous queue for non-interactive work. A synchronous chat experience cannot absorb its 24-hour window. Python SDK code that polls an already submitted `batch` like this is waiting on that queue:

```python
while client.messages.batches.retrieve(batch.id).processing_status != "ended":
    time.sleep(10)
```

- **`tool_search` deferral**, meaning tool search combined with `defer_loading`. It addresses many or heavy tool schemas but adds a search step, and under roughly 10K schema tokens that step is overhead.
- **Code execution round-trips**, such as using the Files API plus code execution for tables and PDFs. When there is nothing to extract or compute, the sandbox only adds tokens.

**What to do.** Decide whether a user is waiting on the response. If one is, take that workload off the Batch API. Removing any lever changes the configuration, so rerun your sweep, the comparison of candidate configurations on pass rate and cost. This is why the eval and the dollars-per-task logging should stay in your loop: they show what the change did to quality and spend.

**What not to expect.** A cost checklist will not tune speed for you, because latency tuning involves different tradeoffs. The Claude Cookbook guide "Cost Optimization on the Claude API" (August 9, 2026) left latency optimization uncovered and said that a follow-up cookbook on it was planned.